Tomás, a technical writer, uses a Claude Code mod that chimes when a long job finishes so that he can read while he waits. In a cloud session in the Desktop app's Code tab, the job ends and he hears nothing.

The mod plays the chime with `$.audio.play`, and in this kind of session sound may simply be switched off. After the app receives a clip, a speaker button appears in the session's title bar. If that button is crossed out, Tomás selects it to turn sound on. He then has to trigger the clip again to hear it.

If there is no speaker button at all, or the clip stays silent after he has also checked window focus and whether the call rejects, he moves on to general mod troubleshooting, beginning with `claude plugin validate` on the mod's directory.